**Is there a record of CAs added to an MCP tunnel, ideally one I can read programmatically and one that bypasses the CDN?**

Claude Enterprise gives you two records of an added certificate authority (CA). One is the tunnel's page in **Organization settings > Tunnels** at claude.ai/admin-settings/tunnels. The other is the Compliance API, which shows the CA only if it's turned on; the activity to look for is `tunnel_certificate_added`.

Neither record bypasses the CDN. Both reach you through Anthropic's content delivery network, the same network that carries Claude requests and responses. No email accompanies a CA change, so someone has to look at these records. After setup and on a schedule, compare the tunnel page's **Certificates** with the CA fingerprints that your own installs print.